**The `references/` directory in claude-for-legal**

`references/` is the directory of shared templates (company-profile, dashboard) in Anthropic's `claude-for-legal` repository. It lives only at the repository root and is not shipped inside any plugin directory. Several of the per-plugin `CLAUDE.md` files, which are practice-profile templates, nevertheless reference it as if it were shipped with the plugin. The repository's root `CLAUDE.md` calls this "a known gap, not a thing to silently move."